**A key that worked in one terminal and is missing in the next**

Opening a new shell does not carry over a Claude API key that was exported in another session, because the export lasts for the current shell session only. Running the command in the new shell sets the key there:

```bash
export ANTHROPIC_API_KEY="sk-ant-..."
```

The value is the API key you created for the Claude API. Once it is set, the Claude SDK and the `ant` CLI pick it up by themselves from the variable named `ANTHROPIC_API_KEY`.